# How to migrate an allowlisted MCP server off `mcp-client-2025-04-04`

These steps apply to Messages API requests (JSON) that use Claude's beta MCP connector, which connects to remote Model Context Protocol servers, and that restrict tools with the deprecated `allowed_tools` list. Suppose the server entry looks like this today:

```json
{
  "type": "url",
  "url": "https://mcp.example.com/sse",
  "name": "example-mcp",
  "authorization_token": "YOUR_TOKEN",
  "tool_configuration": {
    "enabled": true,
    "allowed_tools": ["tool1", "tool2"]
  }
}
```

1. Replace the beta header `mcp-client-2025-04-04` with `mcp-client-2025-11-20`. That value is accepted on the Claude API, Claude Models on Google Cloud (Anthropic managed), Claude Platform on AWS and Microsoft Foundry.
2. Delete `tool_configuration` from the `mcp_servers` entry. Four fields stay: `type`, `url`, `name` and `authorization_token`.
3. Add an MCPToolset, the object that now holds tool settings, to `tools`. Give it `"type": "mcp_toolset"` and copy the server's `name` into `mcp_server_name`.
4. Turn all tools off with `default_config`, then enable `tool1` and `tool2` in `configs`.

The finished request:

```json
{
  "model": "claude-opus-5-6",
  "max_tokens": 1000,
  "messages": [
    // ...
  ],
  "mcp_servers": [
    {
      "type": "url",
      "url": "https://mcp.example.com/sse",
      "name": "example-mcp",
      "authorization_token": "YOUR_TOKEN"
    }
  ],
  "tools": [
    {
      "type": "mcp_toolset",
      "mcp_server_name": "example-mcp",
      "default_config": {
        "enabled": false
      },
      "configs": {
        "tool1": {
          "enabled": true
        },
        "tool2": {
          "enabled": true
        }
      }
    }
  ]
}
```

Send both `mcp_servers` and the matching `mcp_toolset` on every Messages API request. If the server uses OAuth, the value in `authorization_token` is an access token that your application obtains and refreshes itself.